**Briefing: How the Email-Agent Demo Is Told to Present Email Results**

*The file.* `email-agent/agent/CLAUDE.MD` belongs to the email-agent demo in Anthropic's GitHub repository anthropics/claude-agent-sdk-demos. Its title is "Email Agent Subagent Selection Guide", and its stated job is helping the agent select the right subagent for email-related tasks, where every subagent specializes in specific types of operations and has a distinct workflow. It also sets rules for how email results should look.

*The five formatting guidelines.*

1. Use markdown for readability.
2. Refer to emails as `[email:MESSAGE_ID]`.
3. Bold the important information, such as subjects and senders.
4. Limit output to a reasonable amount, 20-50 emails.
5. Include relevant metadata: date, sender and attachments.

*The reason for the reference format.* References written as `[email:MESSAGE_ID]` are clickable in the demo's UI. The angle brackets around a message ID stay in place, so the made-up ID in the file's own example appears as `[email:<abc123@example.com>]`.

*The sample template.* CLAUDE.MD illustrates the guidelines with an example reply that begins with a count of matches, "Found 3 matching emails:", and then gives each email its own bullet. One entry reads:

```markdown
- **Invoice #2024-001** from billing@vendor.com [email:<f8e91234-a876-4321-b098-c3d2e1f09876@vendor.com>]
  *Sent: 2024-01-14 3:45 PM* | 📎 Has attachments
```

The first line of the entry holds the bold subject, the sender's address and the `[email:...]` reference. The second holds the italic sent date and time, followed by the paperclip "Has attachments" note.